**How refusals appear in Claude Message Batches**

Batch processing on the Claude API takes many Messages API requests, runs them asynchronously, and produces one result for each request. Every result entry has a `custom_id`, the identifier that ties it to the request it answers, and a result with a type.

The result type needs careful reading. When a safety classifier declines a request in a batch, the result type is `succeeded`, and the refusal is recorded in the message's stop reason, which is `refusal`. An application that inspects only the type will count declined requests together with answered ones. Detecting a refusal takes two checks: the type must be `succeeded`, and the message's `stop_reason` must be `refusal`.

Recovery is the developer's job. Batches have no server-side fallback, so a declined request is not handed to a different model on the developer's behalf. The developer gathers the refused requests after the batch has ended and sends them to another model, for instance in a second batch.

Gathering them requires data from outside the results. A batch result does not contain the request that produced it, so the application has to hold on to its original prompts and match them to results through `custom_id`. A dictionary keyed by `custom_id` is enough: given a refused entry, the Python expression `prompts[entry.custom_id]` returns the text to resend.

This retry pattern is stable on the Claude API, Amazon Bedrock, Amazon Bedrock (bedrock-runtime), Claude Platform on AWS, Claude Models on Google Cloud (Anthropic managed), Claude Models on Google Cloud (Google managed) and Microsoft Foundry.